Managers at a recruiting agency leave notes on their staff's client calls, and some notes have typos or are out of date. The team's tools specialist wants a page where existing notes can be viewed, corrected and removed.

In Zoom Revenue Accelerator these are conversation comments, and each action has its own OAuth scope, a permission string an app requests. According to the granular scopes reference in the Zoom plugin, a partner-built Claude plugin in Anthropic's knowledge-work-plugins repository, comments are read with `zra:read:list_conversation_comments`, edited with `zra:update:conversation_comment` and deleted with `zra:delete:conversation_comment`. Each is also listed in an `:admin` form:

```
zra:read:list_conversation_comments:admin
zra:update:conversation_comment:admin
zra:delete:conversation_comment:admin
```

The matching endpoints are "Get conversation comments", "Edit conversation comment" and "Delete conversation's comment". The read scope is plural and begins with `list_`, while the edit and delete scopes are singular.